**Keeping Claude's reasoning ahead of a tool call**

Forcing a tool call in the Messages API removes the explanation and the thinking that could precede it, and models such as Claude Opus 5.6 reject forcing with a 400 error. A developer who wants that reasoning, or one setting for all Claude models, can reach the usual goals another way. Requesting the tool in a `user` message encourages a specific call without guaranteeing it. Strict tool use makes inputs match the schema. Structured outputs fix the JSON shape of the response. All three approaches start from `tool_choice` left at `auto`.